**`anthropic.chat.completions.create` (OpenTelemetry span)**

`anthropic.chat.completions.create` is the OpenTelemetry span that the Claude API emits for every authenticated request to its OpenAI-compatible endpoint, `POST /v1/chat/completions`. A span records one step of work in a trace. This span mirrors the API's `anthropic.messages.create` span, the one for Messages API requests, and differs from it only in which requests produce it, in its children and in a few attributes. Its children are `anthropic.model_request` spans, one for each model request.